The bridge in the Slack × Claude Managed Agents quickstart (`managed-agents/slack` in anthropics/claude-quickstarts) is stateless. It is the server that carries Slack mentions to a Claude Managed Agent, an agent that Anthropic runs, and carries replies back. Its only routing state is the `metadata` on the agent's server-side session, which holds two keys:

```
slack_channel
slack_thread_ts
```

Because those values travel with the session, the bridge has no database and no mapping table.